**Troubleshooting: handling responses after adding an MCP server mid-conversation (Claude Messages API beta, Python SDK)**

This entry covers requests that list an MCP connector server in `mcp_servers` and then introduce its tools through a system message with a `tool_addition` block.

**Symptom: `response.content[0]` is not the text you expected.**
The response opens with an `mcp_tool_listing` block for every server whose tool list the API fetched. That block reports `mcp_server_name` and `tools`. Iterate over the content and branch on `type`:

```python
for block in response.content:
    match block.type:
        case "mcp_tool_listing":
            print(block.mcp_server_name, [tool.name for tool in block.tools])
        case "text":
            print(block.text)
```

**Question: can the `mcp_tool_listing` block be stripped before the next turn?**
Leave it in. Return the assistant message exactly as received and continue sending both beta headers. With those in place, the API takes the tool list from the `mcp_tool_listing` block and does not query the server a second time. If you want to control the list yourself, you can pin the MCP server's tool list.

**Check: which headers belong on these requests?**
Two of them. The first is `inline-tools-2026-09-15`. The second is either `mcp-client-2026-09-15` or `mcp-client-2026-11-21`, with exactly one `mcp-client` header per request. Verify that the version you chose is accepted on your platform. In Python, the pair is passed to `client.beta.messages.create` as, for example, `betas=["inline-tools-2026-09-15", "mcp-client-2026-09-15"]`.

**Question: does adding the server late change data retention?**
No. A request that uses the MCP connector stays under the connector's data retention terms, regardless of where in the conversation the server's toolset was introduced.